`http://` and a post-host `@` are URL forms that stop self-hosted Claude Managed Agents 0.20.0 from starting. The `http://` rule, a change from 0.17.0, covers an `issuer_url` and a secret manager address, including variables such as `AWS_ENDPOINT_URL`; move these to `https://`. The `@` rule is a change from 0.16.0. In the server's `ANTHROPIC_BASE_URL`, AWS endpoint, or credential profile's `base_url`, write the character as `%40`. In an `issuer_url`, get an address without an `@` from the identity provider.